Six marketers at an online education firm each keep their own notes on goals and procedures. When Tomasz, who leads them, compares two briefs written in the same week, he finds that they assume different priorities. He wants the whole group working from shared material.

The listing for Kowalah, a Claude marketplace plugin for marketing team leaders, speaks to this problem, with a condition attached. It says: "With a Kowalah account, the team's context, processes and goals sit in one place, so everyone works from the same playbook." The benefit is tied to having an account with Kowalah. For Tomasz, the claim covers three kinds of material (context, processes and goals), and the stated result of holding them together is that all six people follow one playbook.